`MaxRetries` can be set at two scopes in the Anthropic C# SDK. As a property on the client, it sets the number of retries for that client's Claude API calls, replacing the default of two. Through `WithOptions`, it configures a single method call and leaves the original client as it was. In the code, `parameters` is a `MessageCreateParams`.

```csharp
// Whole client
AnthropicClient client = new() { MaxRetries = 3 };

// One call
var message = await client
    .WithOptions(options => options with { MaxRetries = 3 })
    .Messages.Create(parameters);
```